**SEP-2207 rejected a separate OIDC-specific specification**

SEP-2207, a Final Model Context Protocol (MCP) proposal created 2026-02-04, considered writing a separate specification just for OpenID Connect (OIDC). It rejected that option in favor of a unified approach that works for both pure OAuth and OIDC deployments. The two differ in refresh token handling: pure OAuth 2.1 has no standard way for a client to request a refresh token explicitly, while OIDC offers the `offline_access` scope for it.